**Why a Claude Code session's title changed after a plan was approved**

An unnamed Claude Code session may start with an automatic title that summarizes the first prompt and later show one that describes the planned work. The switch happens when a plan is accepted in plan mode. A session that its user already named doesn't receive the plan-based title. For resuming, both the earlier title and the plan-based one are accepted by `/resume` and `claude --resume`, with the same resolution that a user-chosen name gets.